**Which Foundry SDK release supports message threads**

A TypeScript developer who wants to use message threads through Anthropic's Foundry SDK needs the API support that arrived on 2026-10-22. The version released that day was 1.1.0, and its notes described the feature as "add support for message threads". An installation at 1.0.0 or at any 0.x version is older than this addition.